The first result read from a Claude message batch may answer the last request submitted. The Message Batches API returns results in any order, so pairing input number three with output number three can attach the wrong answer. Label each request at creation in the Anthropic Java SDK:

```java
BatchCreateParams.Request.builder()
    .customId("request-1")
```

When reading results, look up the original request by the value each response returns from `customId()`.